**Q: Why doesn't the Claude for Manufacturing quoting skill just give me a total?**

Its rule is "The cost basis is shown, always." The `quote-build` skill in the Claude for Manufacturing plugin reasons that a bare price cannot be defended, while a total broken down by where each figure came from can.

The skill's own illustration makes the contrast. A quote that says only *$14,720* is called useless. One that says *$14,720, of which $6,100 is material at the price we paid on PO-8841 in June, plus 8% scrap* is called defensible, because the material figure points to a price actually paid on a named purchase order and the scrap percentage is stated. The skill has Claude assemble an internal cost-basis sheet alongside the customer quote.